**Q: Why are `appsforoffice.microsoft.com` and `ajax.aspnetcdn.com` on the allowlist for Claude for M365? They don't look related to Claude.**

They are Microsoft dependencies. `appsforoffice.microsoft.com` serves the Microsoft Office.js runtime script, which every Office add-in requires. `ajax.aspnetcdn.com` serves the Microsoft Ajax JavaScript Library, which Office and Office add-ins use, and Microsoft itself lists that domain as required for Microsoft 365.

The Claude add-in always needs both. That holds whether your organization signs in with Claude accounts and uses the Anthropic API (1P) or signs in with Microsoft Entra ID and sends inference to an LLM gateway, Amazon Bedrock, Vertex AI, or Microsoft Foundry (3P).